**`issuer_url` on a federation issuer**

`issuer_url` is a field of the Claude API's `FederationIssuer` object, which records an external OIDC identity provider that the organization trusts for the RFC 7523 jwt-bearer grant. Its value must match the JWT `iss` claim exactly. In the example response of the Get Federation Issuer endpoint, the field looks like this:

```json
"issuer_url": "https://token.actions.githubusercontent.com"
```